# Questions and Answers: Administering Federation Issuers in the Claude API

**Can an Admin API key call the Federation Issuers endpoints?**
No. Admin API keys are not accepted by any of them. Create, list, get, update and archive all require an OAuth access token carrying the `org:admin` scope.

**Which request returns one particular issuer?**
The Get Federation Issuer operation does. It is a GET request whose path ends with the issuer's ID in place of `{federation_issuer_id}`:

```
GET /v1/organizations/federation_issuers/{federation_issuer_id}
```

Although it only reads, this call still needs the `org:admin` OAuth access token.

**How is an issuer archived?**
Archiving is a POST request to the issuer's path with `/archive` added at the end, authorized with the same kind of `org:admin` token:

```
POST /v1/organizations/federation_issuers/{federation_issuer_id}/archive
```

**Who fetches an issuer's signing keys, and when?**
Anthropic does, periodically and in the background. The process is automatic and is known as JWKS polling, where JWKS stands for JSON Web Key Set.

**What shows whether an issuer's JWKS endpoint is healthy?**
The `FederationIssuerPollStatus` object reports the status of automatic JWKS polling for a federation issuer. Its fields give a summary of Anthropic's most recent fetches of the signing keys, which allows the health of the JWKS endpoint to be monitored.